`include/zoom_video_sdk/` holds the Zoom Video SDK for Linux headers in the layout from the Zoom plugin's `video-sdk/linux` skill. Four headers sit at its top level: `zoom_video_sdk_api.h`, `zoom_video_sdk_interface.h`, `zoom_video_sdk_delegate_interface.h` and `zoom_video_sdk_def.h`. A `helpers/` subfolder contains feature-specific interfaces. Two examples are `zoom_video_sdk_audio_send_rawdata_interface.h`, labeled as virtual audio, and `zoom_video_sdk_video_source_helper_interface.h`, labeled as video injection.